Skipping a Claude model tier and effort combination on cost grounds calls for measured evidence and leaves the door open. A team running an eval-driven cost search first takes a token profile measured at the same effort as the candidate, multiplies it by that tier's token prices, and only then decides to hold the candidate back; assumptions by themselves do not justify the decision. Should the estimates later shift, the candidate re-enters the search. The model × effort walk calls this handling calibrated deferral.